**Half our engineers can create IAM roles in the AWS account earmarked for EFS storage. Does that matter?**

It does. In the account that owns an Enterprise Frontier Safeguards (EFS) Amazon S3 bucket, anyone able to create IAM roles, or holding wide S3 and KMS rights, can read transcripts, review files and file metadata, delete files, and cut off Anthropic's access. Weigh that before sharing the account.

Warn them about naming too. The bucket policy refuses roles whose names start with `anthropic-efs-`, except roles in that account with no path whose names continue with the bucket's 20-character digest and a hyphen. Your own roles that need the bucket, including the one running Terraform, must keep `anthropic-efs-` out of both name and path.